**People reading my Claude eval results keep asking "so which one's winning, and what now?" How do I head that off?**

Close the status table with a line that answers both questions. The example table in the `/claude-api hillclimb` workflow, which lists one row per round of changes to a Claude-powered app, ends this way:

```text
Best so far: round 1 (test 0.70). Next: combine round-1 rule with `effort=medium` and re-check latency.
```

The first half names the leader with its test score. The second half states the next experiment. In that example, round 1 added a when-to-search rule and round 2 tried `effort=medium`, which scored 0.68 on test while cutting s/turn to 11.2 from the baseline's 19.8. The closing line proposes using the two changes together.